A junior associate at a wealth management practice has been handed a target portfolio by a senior colleague. His job is to find candidates that could meet it and to report what each one costs, what asset class it belongs to and when it began.

Vanguard Advisor Tools, a connector in the Claude marketplace that brings Vanguard's model portfolio data into Claude, addresses this request. Given a need to solve for a target portfolio, the connector returns detailed model portfolio data. The listing names four kinds of detail among what comes back: expense ratios, asset class, start date and portfolio characteristics.

Those fields line up with his questions. Expense ratios speak to cost, the asset class is given directly, and the start date shows when the model began. The data covers publicly available US models only, and it is informational, not investment advice.